**Nine rounds plus a baseline**

A plan to improve a Claude API app calls for nine eval rounds at three reps, and a single pass with one rep was measured at $4. The baseline must be paid for as well, so ten runs × 3 × $4 comes to $120. Once the user approves a ceiling on that basis, the loop runs those rounds, those reps and that number of cases. Moving to four reps would cost $160, and exceeding the ceiling through reps or the data split has to be raised with the user first. The arithmetic is the hill-climb budget formula, `(N + 1) × R × $X`.